When a URL for changing a vault credential has an AWS region between `aws-external-anthropic.` and `.api.aws`, the request goes to Claude Platform on AWS. The full address is `https://aws-external-anthropic.$AWS_REGION.api.aws/v1/vaults/$VAULT_ID/credentials/$CREDENTIAL_ID`, with `$AWS_REGION`, `$VAULT_ID` and `$CREDENTIAL_ID` filled in by the caller. It takes the place of the `https://api.anthropic.com` address that the Claude API uses for the same operation, the beta Update a Credential call sent with `anthropic-beta: managed-agents-2026-04-01`.